Application Default Credentials are how the Anthropic Terraform provider authenticates when `platform = "google_cloud"` selects Claude Models on Google Cloud (Anthropic managed). The account behind those credentials must hold an IAM role on the project. Some resources act on your whole organization, such as `anthropic_external_key` and `anthropic_workspace`, and these need `roles/claude.admin`.